**`unknown option` error from `claude agents --json`**

When Claude Code's JSON session listing fails with `unknown option`, check the order of the words in the command. The error occurs if a flag for an additional directory or for an MCP config comes before `agents`. Move `--add-dir` and `--mcp-config` so they follow `agents`:

```bash
claude agents --add-dir ../shared-lib --json
```

No such restriction applies to `--plugin-dir`, `--setting-sources`, or `--settings`, which work on either side of the subcommand. `claude agents` belongs to agent view, which is in research preview.